**Which crates a Rust program needs before it can call Claude**

Two dependencies come before any Claude API call from Rust: a client library and an async runtime to drive it. Tokio serves as the runtime, added with `cargo add tokio --features macros,rt-multi-thread`. For the client, search crates.io for the package that Anthropic publishes under the short name `anthropic` and run `cargo add anthropic`. That crate is the Rust SDK, and it carries beta status.